**A helper that strips blank content breaks a rule**

Some applications tidy a response before storing it, discarding any content block that has nothing in it. With `claude-fable-5-2`, that cleanup removes something the next request is supposed to include. The same goes for a tool-use loop that resends only the `tool_use` blocks alongside its tool results. Both patterns should be changed so that whatever reasoning blocks Claude Fable 5.2 produced go back untouched each turn. Having no text doesn't exempt a `thinking` block.